**Why a Claude Code session can stay without auto mode until it ends**

Retrying within the same Claude Code session won't help if the server answered that auto mode is turned off by Anthropic or rejected for your account. After either answer, auto mode remains off for the rest of that session, and the fix is to open a new session later. Rule out the other causes first: confirm that your plan, organization, provider, and model meet auto mode's requirements, then look through your settings files for `disableAutoMode`.